A user interface that shows "grading in progress" for an outcome in Claude Managed Agents (beta) has a signal to rely on between the start and the end of an evaluation. The session emits heartbeats for as long as the grader, which scores the deliverable against the rubric, is running. They confirm activity and expose none of the grader's internal reasoning, which stays opaque. The heartbeat's event type is `span.outcome_evaluation_ongoing`.